**Capability versus thoroughness in Claude Code**

Two settings in Claude Code answer two separate questions: how capable the worker is, and how thorough. Real tasks usually require a measure of each, and no single option wins everywhere. To make the relationship concrete, Lydia Hallie's article of July 7, 2026 treats effort as the amount of time granted to the task and the model as the person doing it. A really good generalist corresponds to Sonnet, an expert to Opus, and a specialist in problems almost nobody else has seen to Fable.